**A custom agent UI means Bring Your Own PIN**

A team that wants its own agent interface and full control over it uses the npm distribution of the Zoom Cobrowse SDK, and that choice makes BYOP (Bring Your Own PIN) mode mandatory. Most other use cases are served by the CDN distribution, where agents work in an iframe hosted by Zoom and the session PIN is created automatically without BYOP. The Zoom plugin's `zoom-cobrowse-sdk` skill in anthropics/knowledge-work-plugins states the rule directly: npm integration must use BYOP.